**Briefing: how Migma handles rendering, spam and sending domains**

**Subject.** Migma, a Claude marketplace plugin (claude.com/marketplace/plugins/migma) that designs on-brand email campaigns from within Claude and sends them when the user approves. Its listing states that it improves with every send.

**Rendering.** Migma's listing argues that looking good is only half of an email's job. Migma says its email engine draws on insights from 100,000+ emails. It also says the engine renders across both modern and legacy inboxes, and gives the range as Gmail to Outlook 2003. Both statements are Migma's own claims.

**Reaching the inbox.** Migma runs deliverability checks, whose purpose is to help emails stay out of spam.

**Legal tools.** For consent and for unsubscribes, Migma supplies tools meant to help users follow email laws. The listing names CAN-SPAM and GDPR as examples, and it describes these tools as help with following those laws.

**Domains and webhooks.** Four of the plugin's listed tools deal with domains and their DNS records:

- `migma_check_domain_availability`
- `migma_buy_domain`
- `migma_create_managed_domain`
- `migma_add_dns_record`

Two more deal with webhooks:

- `migma_create_webhook`
- `migma_delete_webhook`

**Summary.** The delivery side of Migma has four parts: an engine said to render from Gmail to Outlook 2003, spam-focused deliverability checks, consent and unsubscribe tools, and tools for domains and webhooks.